**Choice cards in a Cowork project**

A choice card is how Claude can put a decision to you in a Cowork project. Answer it by selecting an option or by replying in the chat; the first answer counts. Work that doesn't depend on your answer goes on meanwhile. These cards are available if your organization deploys Claude Desktop with its own model provider and has turned on the project coordinator.